When a Swift app wants a typed value from Claude, with properties it can read directly, the Claude for Foundation Models package (beta) obtains one through structured outputs. The value arrives in `response.content`, so a property is read as `response.content.destination`. Getting there takes two steps: annotate the type with `@Generable`, optionally describing fields with `@Guide(description:)`, and name the type in the `generating:` argument.

```swift
@Generable
struct Trip {
  @Guide(description: "Destination city") var destination: String
}

let response = try await session.respond(to: "Plan a trip to Tokyo.", generating: Trip.self)
```